**Connector reach still looks small in 2027**

An energy company's integration catalog shows how many employees use each connector with Claude. Its developer knew that most Cowork cloud-session connector use was missing before December 14, 2026, and expected fuller figures afterward. In February 2027 they still look thin.

Some Claude Enterprise Analytics API numbers can be low on any date for restricted organizations. They are `distinct_connectors_used_count` in user activity (in `cowork_metrics` and `chat_cowork_unified_metrics.sessions`), and `distinct_user_count` and `unclassified_call_count` in connector usage. The shortfall can occur if the organization uses customer-managed encryption keys, and the same applies under some other data-handling restrictions.

The developer can ask the company's Anthropic account team whether a restriction applies to the organization. If one does, the catalog should mark these three figures as possibly low whatever date range is shown.